An analyst at a snack company needs to tell Claude exactly which values to return from package photos. So far he has pasted a bulleted wish list into the prompt, and he wants something his Python code can define once and reuse.

A custom tool in the Claude API does that job. In the Claude Cookbook's vision-with-tools recipe, which uses `claude-opus-5-5`, a tool is a dictionary with three keys: `name`, `description` and `input_schema`. The `input_schema` has `"type": "object"`, a `properties` map in which every field carries its own `type` and `description`, and a `required` list naming fields. A trimmed version of the recipe's tool shows the shape:

```python
nutrition_tool = {
    "name": "print_nutrition_info",
    "description": "Extracts nutrition information from an image of a nutrition label",
    "input_schema": {
        "type": "object",
        "properties": {
            "calories": {"type": "integer", "description": "The number of calories per serving"},
        },
        "required": ["calories"],
    },
}
```

The dictionary is passed to `client.messages.create` in the `tools` list.